**Getting a per-session breakdown for a question you define**

*New to smart reports on Claude Enterprise. There's a part of ours called Custom insights with bars in it. What am I looking at?*

Custom insights displays the answers to questions that your organization added to the report. Claude answers each of those questions for every session it analyzed, and the report then shows, for each answer, its share of sessions and its share of spend. Suppose your organization added a question about which stage of a project a session supported. Each answer Claude gave would appear with the portion of sessions and the portion of spend behind it. Select any bar and the report shows you the sessions that make it up.